A repair-shop manager likes the idea of new people getting a code when they text the shop's Mac, and asks his assistant to turn that on.

In the iMessage plugin for Claude Code (`imessage@claude-plugins-official`), that is the `pairing` policy, and the `/imessage:configure` skill tells Claude to push back when a user asks for it. Claude is to explain the consequence: pairing auto-replies a code to every contact who texts the Mac, whether or not they meant to reach the assistant.

The skill leaves a narrow opening. If the user insists and confirms a dedicated line with few contacts, pairing is acceptable, but Claude is told to treat it as a one-off, not a recommendation. The manager would need to meet both conditions. The skill's preferred route is `allowlist`, adding people with `/imessage:access allow <handle>`.